**Making trained-in AI habits visible on a familiar task**

To see how an AI model's trained-in tendencies affect real work, start with a task previously run through AI, one where good output is easy to recognize. Prompt it the normal way and keep what comes back. Then repeat it with small changes, a sycophancy test and a verbosity test, for three runs in all, plus an optional caution test, and observe the differences. Claude Academy presents this procedure under the title "Fingerprints on Your Own Work."